**Which tools does the RocketReach connector expose to Claude? Exact names, please.**

The RocketReach connector for Claude provides nine tools, a tool being an individual function the connector makes available in the conversation. RocketReach's Claude marketplace listing gives them in this order:

- `account`
- `check_person_status`
- `company_lookup`
- `company_search`
- `person_lookup`
- `person_search`
- `ping`
- `profile_company_lookup`
- `email_verify`

All nine names are lowercase, and the multi-word ones use underscores. Both people and companies have a search tool and a lookup tool, seen in the pairs `person_search` and `person_lookup`, and `company_search` and `company_lookup`.